Half the calls succeed and half fail. That is the symptom at a podcast hosting service, where an outbound proxy forwards only the headers on its allowlist and a back-office tool reads records from the company's Claude organization through it.

The proxy is dropping `anthropic-version`, and the Claude Compliance API (the endpoints under `/v1/compliance/*`) doesn't treat a missing header uniformly. Some endpoints reject the request with a 400 `invalid_request_error`. The rest accept it and process it as version `2023-06-01`, so even the calls that appear healthy may not be running on the version the developer chose.

Add the header to the proxy's allowlist and send it on every request, set to an available version, for example `anthropic-version: 2026-10-21`. Once it always arrives, the same client code works on every Compliance API endpoint.